Writing a value and then retrieving it along the exact path the eval takes proves that a Claude agent's memory store is really connected. Looking for a tool in the agent's tool list does the same job for a tool the agent is expected to call. Scores that rest on such a mechanism, including a file the agent should read, deserve no trust until it is shown to take effect end to end. This single up-front test is the probe that the mechanism is wired.